**Q: How many tools does the Revnu connector expose, and which ones deal with the agent and the account?**

The Revnu connector, which lets Claude hand go-to-market work to the Revnu AI growth agent, lists 24 tools in the Claude marketplace. Seven of them are agent and account tools:

- `ask_revnu`
- `agent_message_status`
- `agent_status`
- `agent_thread`
- `whoami`
- `customer_sync`
- `results_get`

The other 17 fall into four groups by name: four lead tools, three blocklist tools, two workflow tools and eight review tools. Users don't need these names to make a request, because the connector's listing says they can ask in plain words, such as "get us more customers."